Spend limit increase requests are the requests that Claude Enterprise members make for a higher spend limit, and the Spend Limits API lets a scheduled job review them. On each run, the job lists pending requests with `GET /v1/organizations/spend_limit_increase_requests`, applies the organization's approval policy, and resolves each request through the approve or deny endpoint. One possible policy approves automatically when the member's current `amount` (their cap) is under a threshold and sends larger caps to a person for manual review.